The event stream that a developer reads in Claude Managed Agents is produced by a stateful interaction with an agent. Setting up that interaction means pointing to an existing agent by its ID, naming an environment that describes container provisioning, and supplying initial instructions for the work. The agent object holds the persisted, versioned definition, while this interaction holds the state of the conversation. Its name is the Session, and its endpoint is `/v1/sessions`.